Each Claude Managed Agents event should be handled once, whether a reconnecting Java client met it in the session history or on the live stream. A plain set of ID strings is enough to track this. The client pages through the full history with `autoPager()` and stores every ID, then tests each streamed event by trying to insert its ID. A failed insert marks a repeat. With the Anthropic Java SDK's beta API, that set is a `HashSet<String>` called `seenEventIds`. Below, `stream` was opened earlier with `streamStreaming(session.id())`; looping over it directly requires SDK 3.3.0+.

```java
var seenEventIds = new HashSet<String>();
for (var past : client.beta().sessions().events().list(session.id()).autoPager()) {
    seenEventIds.add(past._json().orElseThrow().asObject().orElseThrow().get("id").asStringOrThrow());
}

for (var event : stream) {
    Optional<Map<String, JsonValue>> obj = event._json().orElseThrow().asObject();
    if (!seenEventIds.add(obj.orElseThrow().get("id").asStringOrThrow())) continue;
    // first sighting of this event
}
```